**Cheapest prompt change to get fewer confident wrong statements from Claude?**

One small change is a sentence that explicitly permits Claude to admit uncertainty, which can drastically reduce false information. Say when the permission applies and supply the exact wording to use. For a merger analysis, the prompt could read:

```text
As our M&A advisor, analyze this report on the potential acquisition of AcmeCo by ExampleCorp.

<report>
{{REPORT}}
</report>

Focus on financial projections, integration risks, and regulatory hurdles. If you're unsure about any aspect or if the report lacks necessary information, say "I don't have enough information to confidently assess this."
```

The last sentence covers two triggers: Claude being unsure, and the report missing what the analysis requires. Hallucinations (false or context-contradicting output) become less frequent this way but remain possible, so check critical points yourself.